You added `httpx2.alias_httpx()` to `conftest.py`, and your `respx` or `pytest-httpx` mocks still don't catch requests from the Anthropic Python SDK. The cause is order: their plugins have already imported `httpx` by the time that file runs, and the alias to `httpx2` must come before any such import. Move the call into a separate module, then have `pytest` load that module first with `-p`.

```python
# httpx_setup.py
import httpx2

httpx2.alias_httpx()
```

```bash
python -m pytest -p httpx_setup
```